A Python script that joins model names for every Claude rate limit entry has to allow for entries with no model list, such as the `batch` group, where `models` is null. The script below tests the field first, prints the group type, and then prints each limiter with its value. It expects an Admin API key in the `ANTHROPIC_API_KEY` environment variable, which the SDK's default client and the CLI both read. Later pages arrive without extra code, because iterating over `client.organization.rate_limits.list()` from the Rate Limits API fetches them as needed.

```python
import anthropic

client = anthropic.Anthropic()
rate_limits = client.organization.rate_limits.list()

for entry in rate_limits:
    print(entry.group.type)
    if entry.models:
        print("  models:", ", ".join(entry.models))
    for limit in entry.limits:
        print(" ", limit.type, limit.value)
```